**Finance asked what our nightly Claude job would cost if we batched it and cached the long shared prompt. I've only ever looked at input and output prices. Where do the other numbers live?**

They're on the Claude Platform Pricing page, https://platform.claude.com/docs/en/about-claude/pricing. It is the full price list, and it includes both the batch discount and the prompt caching rates.

For a first estimate on Claude Opus 4.8, prices per million tokens (MTok) are $5 for input, $25 for output, $6.25 for a 5m cache write, $10 for a 1h cache write and $0.50 for a cache read. The Batch API takes 50% off input and output. Don't carry the cache read figure over to another model, because that price differs by model; check the Pricing page for the one your job runs on.